Anthropic's Legora customer story sets out why legal work is hard for AI. It says that law firms often discover three weaknesses in general-purpose models: they struggle with specialized legal terminology, miss critical nuances in contracts, and fail to adapt when regulations change. Effective legal AI, by the story's account, has to understand context across hundreds of pages, catch details that determine case outcomes, and maintain absolute accuracy. Legora is a legal technology company that uses Claude.